"To tailor my recommendations, can you briefly describe what your company does and who your ideal customers are?" Claude is meant to put this question to a user at most once per session, and only as a last resort. Before asking, it should have tried the `Me` object, a Common Room lookup and web search, and checked the current conversation for any description of the user's product, ICP (ideal customer profile) or value proposition. The wording and these conditions come from my-company-context.md, a reference file in the Common Room plugin in Anthropic's knowledge-work-plugins repository.